A tax-minded CFO at a company that lost money in earlier years is now forecasting a profit. He wants to know where the past losses enter the calculation and which figure the tax rate applies to.

The formula reference of the 3-statement-model skill in Anthropic's anthropics/financial-services repository shows the lines that follow EBIT (earnings before interest and taxes) and EBITDA (EBIT plus depreciation and amortization) on the income statement:

```
(-) Interest Expense
────────────────
EBT (Pre-Tax Income)
(-) NOL Utilization (from NOL schedule, reduces taxable income)
────────────────
Taxable Income
(-) Taxes (Taxable Income × Tax Rate)
────────────────
Net Income
```

Subtracting Interest Expense gives EBT, or pre-tax income. Past losses enter next as NOL Utilization, the amount of net operating loss used, which comes from the NOL schedule and reduces taxable income. The tax rate applies to Taxable Income, the figure after that deduction. Subtracting Taxes leads to Net Income.